**Requirements for an in-house timing harness for Claude API changes**

This specification describes what a script that compares a current setup with a changed one has to do and record. "The eval" means the project's task set for scoring answer quality.

**R1. Interleaving.** The current and changed setups execute in the same run, interleaved.

**R2. Matched tasks.** Both setups receive the same tasks.

**R3. Representative client.** Timing happens from a client that sees what production sees.

**R4. Warm cache.** The prompt cache is warm during the comparison.

**R5. Probe mode.** The harness can time one request shape. This is the least expensive route for prompt caching, a shortened prompt or a per-call setting. Since timing reveals nothing about answer quality, probe output never marks a change as a win; the change has to meet the eval as well.

**R6. Evidence counts.** Every before-and-after result states how many tasks and how many runs stand behind it. A result from a single run is labeled indicative.

**R7. Slice mode.** When the budget cannot cover repeats on the whole eval, the harness runs a slice, and the outcome is described as a direction rather than a number.

**R8. Baseline.** Until a timed run exists, the workload's current speed comes from logs or is marked "not measured yet". Once timing starts, the current setup is measured beside each change.

**R9. Recorded assumptions.** For the latency report, the harness operator records scope, which wait and percentile is being reduced, the quality bar, the cost limit, the platform, and where and when the baseline was measured.